Pasting a friend's single-file script into an existing console project seemed like a shortcut for a garden centre's plant-care assistant. The script opened with two lines that the developer had never needed before:

```csharp
#!/usr/bin/env dotnet
#:package Anthropic@*
```

The build now stops with `CS1024: Preprocessor directive expected`. Both lines are .NET file-based-app syntax, and either one fails this way when `Program.cs` is compiled through an existing `.csproj`. The Claude API call further down is not the cause.

The repair is to delete the shebang and the directive, leaving a plain `Program.cs` body for the Anthropic C# SDK: `using` statements followed by top-level statements.

```csharp
using System;
using Anthropic;
using Anthropic.Models.Messages;

AnthropicClient client = new();

var message = await client.Messages.Create(new MessageCreateParams
{
    Model = "claude-opus-5-6",
    MaxTokens = 1024,
    Messages = [ new UserMessageParam { Content = "How often should I water basil?" } ],
});

Console.WriteLine(message);
```